While Claude Code ran a long test suite in the background in VS Code, Aiko wanted to watch its progress and halt it if it hung. Her workaround was a second terminal, where she hunted for the process by hand.

The new look of Claude Code in VS Code gave her a direct route in version 2.1.334 (December 1, 2026). Background work gained a Show output link that opened the live output and Stop. Rows for background work named the command, so a test run could be told apart from a build. Monitor events showed the line that was caught.

On that version with the new look, Aiko finds the row with her test command's name and selects Show output to follow it live. If the suite hangs, she uses Stop from there.